**`output_config.format` and `output_format`: both conflict with Claude citations**

`output_config.format` requests structured outputs in the Claude API, and `output_format` is its deprecated predecessor. Including either one yields a 400 error when citations are enabled on any user-provided document. That covers `document` blocks as well as `search_result` blocks. The conflict is structural: citations need citation blocks interleaved with the text output, and the strict JSON schema constraints of structured outputs do not allow that interleaving.